Two partners are opening a subsidiary that needs its own Claude Console account. Jamal, an assistant, offers to register it to save his boss Ingrid some time, although Ingrid is meant to own it.

Ingrid should do it herself, because whoever signs up for a new Console organization becomes its Primary Owner. Using a work email address not already registered with Anthropic, she follows these steps:

1. Sign up with "Continue with Google" or "Continue with email." If her domain uses single sign-on, "Continue with SSO" also appears.
2. Verify the address using the link sent to that inbox.
3. Fill in the organization details form, including organization name, entity type, country and intended use, then choose "Complete setup."

The organization is created automatically with a default Workspace (a space for separating API resources by use case), and Ingrid is taken to its Console.